**`/etc/claude-desktop/managed-settings.json`**

`/etc/claude-desktop/managed-settings.json` is the managed configuration location for Claude Desktop on Linux. It is the file where an organization deploys the configuration that it wants the app to use on a device. Putting the file in place is only part of the job, because the administrator also has to set its ownership and permissions correctly.